**What is "Projects (beta)" in the role editor?**

*Saw it in the capability list while building a custom role. What am I granting?*

In a custom role on a Claude Enterprise plan, Projects (beta) is the capability that lets members use the new version of projects, in which Claude coordinates work across threads. Grant it to the roles that should have the new version and leave it off for the others. It is distinct from the Share projects capability, and the new beta version of projects can't be shared. As with any capability, the feature must be enabled at the organization level before a custom role can give access to it.